**Org sync says `Plugin contains a top-level bin/ directory`. Fix?**

Move the executables. When a Team or Enterprise organization syncs a Claude Code plugin marketplace through **Organization settings** on claude.ai, any plugin with a `bin/` folder at its top level is rejected with an error beginning with that text. Only that plugin is refused; the other plugins in the marketplace still sync. Put the executables in a different directory, for example `scripts/`, and update your hooks or MCP server configs to call them through the plugin root variable, with `<name>` replaced by the file name:

```text
${CLAUDE_PLUGIN_ROOT}/scripts/<name>
```